**Q: Does rotating the server API key kill the schedules made with it? Self-hosted Claude Managed Agents.**

No. Scheduled deployments created with the server API key keep running after you replace that key, so rotation won't interrupt them, and it won't shut them off either.

Their access level is the other thing to know. The credential used at creation determines what the runs can reach, and with the server API key the runs have an administrator's access. Compare that with a deployment created under a person's sign-in, whose runs act as that person with the default access of the `user` role. To stop a deployment created with the key, an administrator pauses or archives it.